A build script on Tunde's machine writes one log line per run. He often has several Claude Code sessions open, and he has been matching log lines to sessions by comparing timestamps.

Claude Code already passes the answer to his script. It automatically sets `CLAUDE_CODE_SESSION_ID` to the current session ID in Bash and PowerShell tool subprocesses, hook command subprocesses, and stdio MCP server subprocesses. The variable exists so that scripts and external tools can be correlated with the session that launched them. Tunde only needs to read it:

```bash
echo "$CLAUDE_CODE_SESSION_ID build started" >> build.log
```

For Bash, PowerShell, and hooks, the value matches the `session_id` field in the hook JSON input, so his log lines join up with what his hooks record. It is updated on `/clear`, so runs after that command show a different ID.